A model-to-group table copied from one Claude organization may be wrong for a second organization. The reason is access: Claude Platform's Rate Limits API reports only the models that the calling organization can use. For those models the coverage is complete, taking in both naming styles, the undated alias (for example `claude-sonnet-4-5`) and the dated ID (for example `claude-sonnet-4-5-20250929`). Every string that counts against a group is found in the `models` list of that group's `model_group` entry.